A pipeline that creates files with `POST /v1/files` and later cleans them up with `DELETE /v1/files/{file_id}` on Claude Models on Google Cloud (Anthropic managed) needs two IAM permissions. If it uses a predefined role, the choices are `roles/claude.user` and `roles/claude.admin`, since `roles/claude.viewer` has neither permission. The creation call is authorized by `files.create`, and the deletion call by `files.delete`.